Where is data at rest kept, and where does endpoint processing happen, for a Managed Agents session on Claude Platform on AWS? The effective value is `"us"`, and the developer has nothing to select, because the platform does not allow the setting to be configured. Its name is workspace geo, one of two independent data residency settings on Claude Platform. The other, inference geo, concerns only where model inference runs.